**Q: I came across something called Finance Toolkit in the Claude marketplace. What does it do, and where do its numbers come from?**

Finance Toolkit is a plugin listed in the Claude marketplace. According to its listing, it gives AI assistants access to 200+ financial metrics. On the origin of those numbers, the listing says the metrics are "calculated transparently from raw financial statements, not pulled from third-party endpoints." In other words, the plugin's claim is that it computes each metric from the underlying statements instead of retrieving a finished figure from an outside service. Both the count of 200+ metrics and the description of the method are the listing's own statements.